**Resuming a long project days later**

A research assistant that works over several sessions needs somewhere to keep its progress. On the Claude API, Claude can write notes to files in a memory directory, then read, revise or delete them in later conversations, because the files persist between sessions. Notes on findings and open questions fit there. Secrets do not, and no API key, password or token should ever be written into these files. The feature that provides this store-and-retrieve ability is the memory tool.